# Timeline: Claude Code's extension points, August 14 to September 19, 2025

Developers extend Claude Code through the SDK, through hooks tied to session events, and through MCP servers. These releases expanded all three over five weeks.

**August 14, version 1.0.77.** The Claude Code SDK added session support and began tracking permission denials.

**August 16, version 1.0.82.** SDK requests became cancellable. A new SDK option, `additionalDirectories`, allowed custom paths to be searched.

**August 19, version 1.0.85.** Hooks gained a new event with the introduction of SessionEnd.

**August 27, version 1.0.94.** The SDK accepted custom tools written as callbacks.

**September 10, version 1.0.110.** OAuth tokens for MCP servers started refreshing proactively, ahead of their expiration.

**September 12, version 1.0.112.** SessionEnd hooks gained support for `systemMessage`, the hook output field for displaying warnings and context.

**September 19, version 1.0.119.** MCP servers could be given dynamic headers through the `headersHelper` configuration.

Read by need, the list points to specific names. Dynamic request headers for an MCP server map to `headersHelper`. Running something when a session ends maps to the SessionEnd hook, with 1.0.112 required if the hook uses `systemMessage`. Searching extra folders from an SDK program maps to `additionalDirectories`, and defining a tool in the program's own code maps to the callback tools of 1.0.94. Ten days after the last entry, Claude Code 2.0.0 (September 29, 2025) renamed the Claude Code SDK to the Claude Agent SDK.